A Claude API tool definition carries one description for the tool as a whole and one for each parameter. With the Java SDK's tool runner (beta), which runs Claude's tool calls for the application, that text is written directly on the class that models the tool's input. Parameter text is attached to each public field with `@JsonPropertyDescription`, while the overall text sits on the class as `@JsonClassDescription`. Both annotations come from Jackson's `com.fasterxml.jackson.annotation` package.

```java
@JsonClassDescription("Add two numbers together")
static class CalculateSum {
    @JsonPropertyDescription("First number")
    public double a;

    @JsonPropertyDescription("Second number")
    public double b;
}
```